An architecture firm has Claude Managed Agents draft material schedules for its building projects. To learn when anything changes, the firm's small server holds one streaming connection open per job, and the developer is tired of babysitting them.

Managed Agents webhooks are the alternative to holding an SSE stream or polling. Anthropic sends a POST to your HTTPS endpoint when a Managed Agents resource changes state, and every delivery is HMAC-signed. The endpoint is registered in the Console under Manage -> Webhooks.

Payloads are thin: they contain the event type and resource IDs only. The handler therefore fetches the resource to see its current state. In Python, with `event` returned by `client.beta.webhooks.unwrap()`:

```python
data = event.data
match data.type:
    case "session.status_idled":
        session = client.beta.sessions.retrieve(data.session_id)
```

The firm's server can then update the project from `session`.